A game developer on a Linux workstation lets a coding agent run commands in her project. She would like those commands to stay away from unrelated folders and websites, and her studio's IT lead wants the same boundary for everyone.

Claude Code's sandbox sets that boundary. When the sandbox is on, the operating system limits which files and sites Claude's commands can reach. Sandboxing is available on macOS, Linux and WSL2, so her machine is covered.

For the whole studio, the IT lead can use managed settings, the configuration that administrators set for Claude Code. Sandboxing, permissions and deny rules can all be enforced through managed settings, and managed rules take precedence over the ones developers add.